**Q: Do I have to opt in to the big context window or switch on thinking for Claude Fable 5.1? And does it need a particular cloud?**

Neither needs switching on. Claude Fable 5.1 (`claude-fable-5-1`) launched on September 1, 2026 with a 1M token context window by default, and its adaptive thinking is always on. Maximum output is 128k tokens. Claude Mythos 5.1, released the same day for Project Glasswing participants, had those same three specifications.

You also had a choice of platform. At launch, Claude Fable 5.1 was offered in five places: the Claude API, Claude in Amazon Bedrock, Claude Platform on AWS, Claude Models on Google Cloud (Google managed), and Claude in Microsoft Foundry.